**Letting users sign in with Google instead of using a credentials file**

To have people sign in to Google from inside Claude Desktop on 3P, with no credentials file, supply a Google OAuth client of the Desktop-app type. Google does not regard a Desktop-app client's secret as confidential, which is why it can be set through the Admin Console. For Google Cloud's Agent Platform (formerly Vertex AI), the client ID goes in `inferenceVertexOAuthClientId` and the secret goes in `inferenceVertexOAuthClientSecret`. The app has supported this pair of string keys since version 1.2581.0.